**Is it safe to assert that the stream's first event echoes the model I asked for?**

Not when server-side fallback is on. That beta feature of Claude Platform (header `server-side-fallback-2026-07-01`) retries a refused request on another model inside the same API call, and the opening `message_start` event can name either the requested model or the fallback model.

Two cases put the fallback model there from the start. One is a refusal that happens before any output. The other is sticky routing, a server-side fallback behavior under which `message_start` already names the fallback model. A test that requests `claude-opus-5-6` and asserts equality could fail in either case. Treat `event.message.model` in the Python SDK as your initial value, then update it from `to.model` at every `fallback` content block.